**Show notes that arrive wrapped in chatter**

For a podcast hosting service, Claude reads each transcript and returns a title, a guest list and chapter names. The developer strips stray sentences from around the data with regular expressions, and the parser still fails now and then.

Structured outputs in the Claude API replace that cleanup code. They hold Claude's response to a JSON schema that the developer supplies, so a response that finishes normally is valid and parseable. There is no separate tool to install: structured outputs enhance the Messages API itself, in its response format (`output_config.format`), in tool parameter validation (`strict: true`), or both.

The guarantee covers normal finishes only. With `stop_reason: "refusal"` the output may not match the schema, and with `stop_reason: "max_tokens"` it may be incomplete, so the service should check `stop_reason` before parsing.